**Briefing: peer learning on the Claude SMB Tour**

**Subject.** The Claude SMB Tour was a run of free, half-day AI workshops that Anthropic and its build partner Tenex held in ten U.S. locations for more than 1,000 small business owners and operators. Lina Ochman, Anthropic's Head of U.S. SMB, published her lessons from it on September 10, 2026. One lesson was that owners want to learn from their peers.

**How rooms were filled.** A local partner filled every room. Chambers of commerce, regional AI hubs and economic development organizations invited their own members.

**What attendees valued.** The hands-on build session ranked first among highlights in the exit surveys. Hearing how other owners had solved the same problem came next. Attendees asked for a shared repository of peer use cases more often than they asked for any product feature. Owners also grouped up by industry, traded numbers and requested the attendee list.

**Who was already teaching.** By Ochman's count, roughly one attendee in five was already a consultant or educator teaching other small businesses, and several owners had taken on that role since. Her example was Pat Miller, who runs Small Business Owners Community, a nationwide solopreneur group and daily podcast. Miller says it could not exist without Claude Cowork handling production, and he teaches Claude to other solo founders.

**Ochman's conclusion.** She wrote: "The most effective teacher for a small business owner is another small business owner using AI to tackle similar challenges."